**New to the Claude Agent SDK. For a follow-up message in Python, do I need to send the earlier messages again like a chat history array?**

You don't. Leave the `ClaudeSDKClient` context open, read the first turn's stream to the end, and call `.query()` again on that same client. It remembers the earlier turn without any history being re-sent. In the example, `expense_options` is the agent's `ClaudeAgentOptions`.

```python
async with ClaudeSDKClient(options=expense_options) as client:
    await client.query("Lunch with Acme, $47")
    async for _ in client.receive_response():
        pass  # consume the stream

    await client.query("What about $90?")
    turn2 = [m async for m in client.receive_response()]
    print(turn2[-1].result)
```

This is the in-memory mode, so the conversation dies when your process does. For one that survives a restart, save the `session_id` and use `resume=session_id`.